# How to run a PR evaluation with `claudecode.evals.run_eval`

These steps cover the SAST (Static Application Security Testing) Evaluation Tool in Anthropic's GitHub repository anthropics/claude-code-security-review, which runs the Claude Code Security Reviewer against a GitHub pull request (PR).

**Step 1: Check the software.** You need Python 3.9+, Git 2.20+ and the GitHub CLI (`gh`). The Git version is required for worktree support, and `gh` provides API access.

**Step 2: Set the environment variables.** `ANTHROPIC_API_KEY` is required, because it gives the tool access to the Claude API. `GITHUB_TOKEN` is recommended rather than required, and the reason for setting it is GitHub API rate limits.

**Step 3: Write the PR specification.** The command takes one required positional argument, in the format `owner/repo#pr_number`.

**Step 4: Run the command.** In this example, `example/repo#123` is a placeholder to replace with a real PR:

```bash
python -m claudecode.evals.run_eval example/repo#123 --verbose
```

**Step 5: Add options if the defaults do not suit.** Three flags are available:

| Option | Effect | Default |
|---|---|---|
| `--output-dir PATH` | Directory for results | `./eval_results` |
| `--work-dir PATH` | Directory where git repositories are cloned and stored | `~/code/audit` |
| `--verbose` | Turns on verbose logging that shows detailed progress | None listed |

With neither directory option given, results go to `./eval_results` and repositories are kept under `~/code/audit`.